# `allowedWorkspaceFolders`: read-only entries with an unset `%VAR%` in Claude Desktop

`allowedWorkspaceFolders` stopped ignoring certain read-only entries in Claude Desktop v3.6556.1 (2026-10-22). When a read-only entry's `%VAR%` is unset or unsupported on a device, which covers any `%VAR%` on an SSH host, the folder holding the variable becomes read-only. For `~/Work/%X%/a`, that folder is `~/Work`. If the entry starts with the variable, every allowed folder becomes read-only. A variable that only another operating system sets, such as `%APPDATA%` on macOS or on an SSH host, still leaves the entry without effect there.